An online shop's refund agent has two custom tools: `ask_manager`, which pings a person, and `issue_refund`, which moves the money. The developer expected everything to freeze while the manager thinks it over, yet the agent carried on with its other tasks.

This is how a Claude Managed Agents session behaves when it was created with async tools (`async_tools={"type": "enabled"}`), the setting that lets the agent work while calls run. An approval holds its own call and nothing more. The agent's other work continues, and a custom tool that asks a person doesn't stop it.

The gate belongs on the action itself. Put `always_ask` on `issue_refund`, or have the code that performs the refund check that the approval was given. If the shop needs all work to stop while a person decides, the session should be created with async tools left off.